**Why a variable comes out empty in a Claude Code HTTP hook header**

A header written as `"Authorization": "Bearer $MY_TOKEN"` can reach the endpoint with nothing after `Bearer`, even though the syntax is right. Claude Code HTTP hooks accept both `$VAR_NAME` and `${VAR_NAME}` for environment variable interpolation in header values, but a reference stays empty unless the hook explicitly permits that variable. The permission comes from the hook's `allowedEnvVars` array, so the fix is to list the name there:

```json
"headers": { "Authorization": "Bearer $MY_TOKEN" },
"allowedEnvVars": ["MY_TOKEN"]
```